# Design note: bundle scope decides where Claude Tag domain rules apply

In Claude Tag, admins add domain entries to bundles, and a bundle's reach sets the reach of its entries. An entry either allows a hostname with no credential attached or blocks it, for requests that Claude's sandbox sends through Agent Proxy.

## How a bundle reaches a channel

Each bundle has a **Where it applies** list. An entry works in a Slack channel only when that list contains one of these:

- the channel itself
- the workspace the channel belongs to
- a channel group that matches the channel
- **Slack**

Direct messages are a separate case. Adding a bundle to a channel doesn't make it apply in DMs, so a host that works in the channel can still be reported as blocked in a DM.

## Scoping a block to one place

Suppose one team's channel shouldn't reach `uploads.example.com`, while other channels still use it. Putting the block in a widely applied bundle would cover all of that bundle's channels. The way to limit a block to one workspace or channel is to put it in a bundle that applies only to that place.

With such a bundle in hand, open **Organization settings > Claude Tag** and select it from the **Bundles** tab under **Claude's access**. On the bundle's page, click **Add** under **What's in it**, pick **Domain**, and select **Block**. Complete the fields and confirm with **Block domain**. The **Blocked** badge on the entry under **What's in it** marks it as a block, and it is the badge to look for when an allowed host stays unreachable in that channel.